The Inference hooks protocol (Claude Enterprise only) grows over time, and an AI security server stays compatible by reading what it knows and skipping the rest. It ignores unknown fields anywhere in a frame, unknown keys in `metadata`, new `source.application` values, content blocks whose `type` it doesn't recognize, and messages whose `role` is neither `user` nor `assistant`. An unfamiliar block type or field is never grounds for rejecting a request. A tool's arguments in `input` are different: they aren't protocol fields, so they must still be scanned.